**File-tool `(*)` allow rules are not a boundary in Claude Code**

A file-tool `(*)` allow rule, such as `Edit(*)`, should not be relied on to keep that tool in Claude Code's working directories. Versions before v2.1.317 treat the rule as the bare tool name, the form that pre-approves outside paths too. Later versions can do the same if Anthropic turns the working-directory limit off. The recommended alternative is to block file-tool reads and writes outside the working directories.